**Enabling caching optimizations across MCP sampling requests**

Caching optimizations in Model Context Protocol (MCP) sampling are enabled when a client carries metadata forward. If an earlier tool call or tool result is included again in a later sampling request, the client SHOULD leave that block's metadata in place. The metadata lives in the optional `_meta` field, found on `ToolUseContent` for the call and on `ToolResultContent` for the result. Both types were deprecated in protocol version 2026-07-28 under SEP-2577, with the specification keeping them for a minimum of twelve months.